Ingrid, a security engineer, has Claude Code call an approval server before tool calls. She reasons that if the server is down, nothing gets approved, so nothing runs.

That assumption is wrong by default. On `PreToolUse`, a `command`, `http` or `mcp_tool` hook that times out doesn't block the tool call, unless it is a hook whose failure blocks the action. The call moves on through the normal permission flow, so a stalled hook is no gate. To block on timeout, she sets this on the hook:

```json
"onFailure": "block"
```

The field needs Claude Code v2.1.295 or later, and v2.1.328 or later for `mcp_tool` hooks.

Two cases differ. An Agent SDK callback hook that exceeds its timeout does block the tool call. And with Code Mode, `PreToolUse` timeouts work differently.